**Output format for `awsCredentialExport`**

`awsCredentialExport` is the Claude Code setting for a command that prints AWS credentials for Amazon Bedrock. The command must output JSON in this format:

```json
{
  "Credentials": {
    "AccessKeyId": "value",
    "SecretAccessKey": "value",
    "SessionToken": "value",
    "Expiration": "2026-01-01T00:00:00Z"
  }
}
```

Claude Code also accepts the flat output of `aws configure export-credentials --format process`, which puts the same keys at the top level instead of nesting them under `Credentials`. The `Expiration` key is optional.